**How `pip` resolves `anthropic` on Python 3.9**

`pip`, when run under Python 3.9, keeps resolving the last 0.x release of the `anthropic` Python SDK for the Claude API. It does not select a 1.x release, because 1.x requires Python 3.10 or newer. The practical effect is that the publication of 1.x does not disturb a project that stays on 3.9: it continues to receive the 0.x SDK, and nothing breaks until the project moves to a newer interpreter.